# Recipe: four values from one non-streaming Claude API call in bash

**Goal.** Ask Claude Opus 5.6 (`claude-opus-5-6`) a question through the Messages API with cURL, then keep the answer, both token counts and the stop reason.

**Step 1. Send the request once and hold the result.** Command substitution places the JSON reply in a variable. The body follows the three-field shape of Anthropic's basic example: `model`, `max_tokens` set to 16000, and a `messages` array containing one user message with string `content`.

```bash
response=$(curl -s https://api.anthropic.com/v1/messages \
  -H "Content-Type: application/json" \
  -H "x-api-key: $ANTHROPIC_API_KEY" \
  -H "anthropic-version: 2026-10-21" \
  -d '{"model":"claude-opus-5-6","max_tokens":16000,"messages":[{"role":"user","content":"What is the capital of France?"}]}')
```

**Step 2. Print the answer.** Pipe the saved variable into `jq`, the JSON extraction tool. The reply's `content` is an array of blocks, so the filter looks for the first block whose `type` is `text` and returns that block's text. The `-r` flag removes the JSON quotes around the output.

```bash
echo "$response" | jq -r 'first(.content[] | select(.type == "text")).text'
```

**Step 3. Save the remaining fields.** Each one is read from the same `$response`, with the same `echo "$response" | jq -r '<filter>'` pattern:

```bash
input_tokens=$(echo "$response" | jq -r '.usage.input_tokens')
output_tokens=$(echo "$response" | jq -r '.usage.output_tokens')
stop_reason=$(echo "$response" | jq -r '.stop_reason')
```

The first two variables hold usage figures. The third, `stop_reason`, is the value that a tool-use loop reads.